**A policy for new workspaces** is the tool for enforcing customer-owned storage in Enterprise Frontier Safeguards (EFS), which is in beta. Customer-owned storage places a workspace's Sealed Safety Data in a bucket in your own cloud account, such as an Amazon S3 bucket. With the policy, you can require it for every new workspace that keeps Sealed Safety Data. The requirement is scoped to new workspaces that keep such data.